Which credential reads your Claude token counts and costs depends on the kind of organization you have. On Claude Enterprise (claude.ai organizations), bring a key with the `read:analytics` scope. In a Console organization there are two choices, an `org:admin` OAuth token or an Admin API key. These are the credentials for `/v1/organizations/analytics/usage` and `/v1/organizations/analytics/cost`, the beta Usage and Cost Analytics endpoints.